The **File verdict timeout (ms)** setting applies only to file frames, the requests that Inference hooks (Claude Enterprise only) send to your AI security server when file checks are on. It is independent of the timeout used for prompts and tool calls. Its range is 1 to 10,000ms, and it starts at the top of that range, 10,000ms. Transmission of the frame is included in the limit, which means a slow link carrying a large frame can exhaust it.